**My team lead describes `auto` in Claude Managed Agents as a lighter review queue, where we still glance at each call before it goes through. Is that accurate?**

No. Under the `auto` permission policy the server evaluates each tool call, and a call it determines to be safe executes exactly as it would under `always_allow`. Your client isn't asked, no person sees the call beforehand, and its effects may not be reversible. Only calls on which the server reached no determination pause for approval.

Custom tools differ because your application executes them: a safe custom tool call is delivered to your client marked `allow`.

If someone must review a tool's calls before they run, give that tool the `always_ask` policy.